Scripts are how the lone developer of a food-truck menu writer has done everything so far, and now a teammate would rather work in the Claude Console. The teammate's AWS principal, which holds `AnthropicInferenceAccess`, cannot get in. On Claude Platform on AWS, opening the Claude Console requires one IAM action, `aws-external-anthropic:AssumeConsole`, and that policy does not include it.

There are three ways to obtain it. `AnthropicFullAccess` allows it through its `aws-external-anthropic:*` grant, together with every other action. `AnthropicLimitedAccess` allows it only under a condition, which the AWS Managed Policy Reference entry for that policy covers. A custom policy can also grant `aws-external-anthropic:AssumeConsole` directly. The action does not bind to a workspace ARN, so a statement scoped to one workspace will not grant it.